**List Session Thread Events (Claude API beta)**

List Session Thread Events is a GET endpoint in the Claude API beta reference that lists the events of one thread within a session.

```
GET /anthropic/v1/sessions/{session_id}/threads/{thread_id}/events
```

The reference attaches a warning to this endpoint: the result of a built-in tool call can be a `user.tool_result` event or an `agent.tool_result` event. Code that reads the list should therefore handle both event types.